`claude/code_review` is the name by which a Claude Approvals policy file refers to Claude's Code Review of a GitHub pull request. It should stay in a rule that matches the files you want reviewed, so that automatic Code Reviews continue in observe mode and after the policy is enforced. Both starter policies name it. "Keep two people on each change" does so in this rule:

```yaml
  - purpose: "A change takes two people."
    paths: ["**"]
    verdict: { claude: comments, seats: 2 }
    advisory: [claude/code_review]
```